**Handoff checklist when the AWS engineer and the Anthropic admin are different people**

Setting up zero data retention (ZDR) for end customers on Amazon Bedrock often involves two people: an engineer with AWS access and an admin who can accept Anthropic's terms. End customers are the customers your company serves with Claude. In this split, request access with the AWS CLI, because it produces a link to pass along. Make one request per AWS account, not one per region, and make it when the admin is available.

**Agree beforehand.** Settle on the Claude API organization that holds your user profiles, because an AWS account link is something you can't undo yourself. If those profiles are on Claude Platform on AWS, ask your Anthropic account team how to get ZDR.

**Engineer.** Confirm that the AWS CLI is 2.42.0 or newer, that the role can run the request commands and carries `sts:GetWebIdentityToken` plus `sts:TagGetWebIdentityToken`, and that an hour or more is left in the session. That calls for a role allowing sessions beyond one hour. With the application token in hand, send this link as a secret; it stops working after an hour:

```text
https://portal.anthropic.com/partner-login/aws#applicationToken=<application token>
```

Add the AWS account ID, the organization name, and the admin's steps below.

**Admin, within 10 minutes of the Verification Portal opening.** Sign in to the agreed organization, even in a browser that is signed in already. Link the AWS account, even if it was linked before, selecting **Customer use** if prompted. Accept the **Platform Zero Data Retention terms**, unless your company has already done so.